# How to handle a chat message that arrives while an async tool is still working

Suppose that a support agent built on the Claude API started a slow custom tool, got a running result (`"status": "running"`), and Claude ended its turn. With async tools, available on models that support them, the application now waits for a running call to have output. No `wait` call is pending, so the output simply goes to Claude in a `user` message as a late result: a `tool_result` block with the earlier call's `tool_use_id`. Meanwhile the user types a question.

**If nothing is ready,** send the user's message in the normal way. The call remains running.

**If a result is ready,** place it ahead of the user's words in one message. `tool_result` blocks always precede text, though several of them may appear in any order:

```json
{
  "role": "user",
  "content": [
    { "type": "tool_result", "tool_use_id": "toolu_01", "content": "Job 12 finished: 40 orders matched." },
    { "type": "text", "text": "Any news on the order search?" }
  ]
}
```

**On Claude Haiku 5.5,** use two requests. Send the ready result by itself, wait for Claude's response, and then send the user's text. Claude Haiku 5.5 disregards a late result more often when user text shares the message.

The result above has no `status`, which makes it final, so any later output from job 12 is dropped.

Two safeguards apply even though the result sits in a `user` message. It is tool output and must be treated as untrusted, and repeating the job ID doesn't change that. A message that the application sends to deliver late results also must not be counted as the user's approval of a risky call that Claude makes next.